**My client marks advice as received once the advisor thread terminates in Managed Agents. Is that safe?**

It isn't. In Claude Managed Agents (beta), each consultation with the advisor model runs in a thread called `anthropic.advisor`, and its advice is delivered to the primary thread as `agent.thread_message_received`. That event typically precedes `session.thread_status_idle` and `session.thread_status_terminated` for the advisor thread, but the platform makes no ordering guarantee.

Seeing idle or terminated therefore tells you nothing about whether delivery has happened. Base your logic on the advice event itself, identified by `from_agent_name` equal to `anthropic.advisor`. Also allow for it never coming: a session-level `user.interrupt` during a consultation terminates the thread without delivering advice. Advisor models are unavailable on Amazon Bedrock.